**Where does JAKALA say it's heading next with AI? More tools and more Claude deployments internally?**

Marco Di Dio Roccazzella, Global Managing Director of JAKALA's Data and AI Business Line, framed the goal differently in Anthropic's case study. "The roadmap is not about adding more AI to JAKALA," he said. The aim he stated is to make the company's AI Factory "the reference operating model for enterprise AI transformation in Europe." The AI Factory is the flagship offering of JAKALA, a Milan data and AI company. It is an integrated delivery model that brings proprietary data infrastructure, in-house AI products and production agents into one governed engagement, with Claude as its reasoning engine.